Match days bring most of the traffic to a football app that writes live commentary with Claude Opus 4.7. The company arranged a capacity commitment for that model, and the engineer drafting the upgrade plan has penciled in "same arrangement" next to Claude Opus 5.6.

That line needs to change. The commitment is for Priority Tier, and Claude Opus 5.6 doesn't support Priority Tier. An organization that holds such a commitment has to plan its capacity for Claude Opus 5.6 separately.

This applies to migrations from Claude Opus 4.8, Claude Opus 4.7, Claude Opus 4.6, Claude Opus 4.5 and Claude Opus 4.1. For the commentary app, the practical step is to work out match-day capacity for `claude-opus-5-6` as its own item in the plan, without counting on the Priority Tier commitment, before the model ID changes.